Several biostatisticians at Noor's organization, which has HIPAA compliance enabled in Claude, have analyses left in a desktop research app that has closed. Noor, an Owner, wants them to rescue that work, but she isn't ready to enable new research tools across the organization.

She can keep those decisions separate. The closed app is the standalone Claude Science desktop app, and Claude Science (beta) has since moved into Claude. A HIPAA organization doesn't need to turn on Claude Science to let members add their work from the standalone app. Members can do that until March 31, 2027, and former app users add their work at claude.ai/move-claude-science.

If Noor later considers turning it on, she should know that Claude Science is not HIPAA eligible, isn't covered under the organization's Business Associate Agreement (BAA), and must be kept free of protected health information (PHI).